**The Google refresh token in Claude Desktop on 3P**

The Google refresh token is the credential that Claude Desktop on 3P stores after in-app Google sign-in to Google Cloud's Agent Platform (formerly Vertex AI). It stays in the app and isn't handed to sessions. For each session, the app exchanges the refresh token at Google for a short-lived access token and gives the session that access token. Renewal of the access token happens in the background.